# How to carry MCP over a Unix domain socket

The Model Context Protocol (MCP), revision 2026-07-28, is transport-agnostic: any channel that supports bidirectional message exchange can carry it. Clients and servers **MAY** add a custom transport when they have a specific need. These steps apply the rules to a Unix domain socket, and they hold equally for TCP.

**1. Borrow the framing.** A Unix domain socket is a reliable bidirectional byte stream, and a custom transport over such a stream **SHOULD** reuse the framing of MCP's standard stdio transport instead of inventing one. That framing is newline-delimited JSON-RPC over a byte stream. The only part of stdio that is tied to standard streams is its process-lifecycle rules.

**2. Keep the message format.** Messages stay JSON-RPC, and they **MUST** be encoded as UTF-8.

**3. Keep the message patterns.** Preserving MCP's message patterns is a **MUST** for a custom transport, just like preserving the JSON-RPC format.

**4. Keep metadata in each request.** The per-request metadata model is the third thing that **MUST** survive. In this revision, all protocol metadata rides in the message body. Each request states its protocol version and client capabilities in fields under `_meta.io.modelcontextprotocol/*`, so the client includes them on every request it writes to the socket.

**5. Write down what is yours.** A custom transport **SHOULD** document three things to help other implementations interoperate:

- how a connection is established,
- how messages are framed (here, one line saying that the stdio framing is reused),
- how cancellation works.

Steps 2 through 4 are hard requirements. Steps 1 and 5 are recommendations at the SHOULD level.